**Keeping a history of the reports an agent writes**

To know which reports an agent created or modified, a developer needs a record that is made deterministically after the file operation. The Claude Cookbook's chief of staff example, published September 12, 2025 and written with the Python Claude Agent SDK, asks its agent for a Q2 financial forecast. The report lands in `chief_of_staff_agent/output_reports/`, and the activity appears in `chief_of_staff_agent/audit/report_history.json`. That entry comes from a PostToolUse hook, a script triggered once a tool finishes, matched to the Write and Edit tools. The script is `.claude/hooks/report-tracker.py`. Because `.claude/settings.local.json` holds its configuration, the example includes `"local"` in `setting_sources`.